**Q: I switched my Linux session from GNOME to KDE and Claude Desktop lost my API key. Expected? What else causes this?**

Yes. In Claude Desktop on third-party (3P), a key saved under GNOME Keyring can't be decrypted in a KDE session, or the reverse. Enter the key again in the in-app configuration window, then restart the app.

The same two steps are needed on a Mac after the login keychain is reset or after the Claude Safe Storage item is removed from the keychain. Rolling the app back also requires them: versions earlier than Claude Desktop 4.29.0 send the encrypted text as if it were the key, and the inference provider refuses it.